# The `match` Object in Claude Tag Domain Entries: Lists, Omissions and `null`

Four lists decide whether a domain entry, an allow or block rule in a Claude Tag Bundle, applies to a request. In the Claude Tag API (beta, Claude Enterprise organizations only), they are `hosts`, `ports`, `methods` (`http_methods` in Ruby) and `path_patterns` (`pathPatterns` in Java and PHP, `PathPatterns` in C# and Go). Items within one list are alternatives, while the lists combine: a request must fit at least one item in each. Port numbers run from 1 to 65,535.

When you add an entry, `hosts` is always required. The other fields can be listed, omitted or, with one exception, sent as `null`.

| Field | Omitted, allow | Omitted, block | `null` |
| --- | --- | --- | --- |
| `ports` | `443` | Every port | Every port, block entries only |
| `methods` | `GET`, `HEAD`, `OPTIONS` | Every method | Every method |
| `path_patterns` | Every path | Every path | Every path |

The exception is an allow entry's `ports`, which has to be a list.

For `methods`, a complete list and `null` aren't equivalent. The field accepts seven values: `GET`, `HEAD`, `POST`, `PUT`, `PATCH`, `DELETE` and `OPTIONS`. A block entry stops only what it lists, so one naming all seven leaves `PROPFIND` unblocked, whereas `null` blocks it too.

Responses show a fifth member, `match.condition`. It's a string rather than a list, and it holds an extra condition on the request in Common Expression Language (CEL). The API can return it but can't set it. With no condition, the value is `null`, which appears as `None` in Python and Rust, `nil` in Ruby, `Optional.empty()` in Java and `""` in Go.